No history, no search, no access.json and no skill: one of Anthropic's channel plugins for Claude Code leaves all four out. Its interface runs in a single browser tab, and each reload begins from a fresh state. The plugin is fakechat, whose README presents it as a development tool for testing the channel contract and says it is neither a real channel nor a messaging bridge.